Five fields reach a client that asks the Zoom plugin's meeting dashboard example (in `anthropics/knowledge-work-plugins`) to fetch a meeting: `id`, `topic`, `start_time`, `join_url` and `host_email`. They are picked from `details`, the data Zoom returns for `GET https://api.zoom.us/v2/meetings/{meetingId}`, a request authorized with `Authorization: Bearer <token>`. The function that makes that request is `getMeetingDetails`.

```javascript
const details = await getMeetingDetails(meetingId);
// ...
res.json({
  success: true,
  meeting: {
    id: details.id,
    topic: details.topic,
    start_time: details.start_time,
    join_url: details.join_url,
    host_email: details.host_email
  },
  message: 'Meeting tracked. Events will be received via webhook.'
});
```